**Restricting a session that was created with too much access**

You may discover that a Claude Managed Agents (beta) session was started with a tool it should not have, such as `bash`. Editing the agent will not help, since agent changes apply to new sessions only. The fix is made on the session itself once it is `idle`. Send the complete list of tools it should have from then on, because entries you omit are not kept. The operation is an update of that session's `tools` array.